The `--dangerously-skip-permissions` flag, which lets Claude act without asking first, cannot be combined with the root user on Linux and macOS: Claude Code refuses to start with this flag when running as root. Sessions that use the flag should always run inside a container, a VM, or the sandbox runtime, so run that environment as a non-root user.